Two different parties can hold up an agent's turn on a self-hosted Claude Managed Agents server. One is your application, which alone can respond to custom tool calls and tool confirmation requests. The other is the worker side: if a call to a worker-run tool like `bash` sits unclaimed for around 3 minutes, the session waits until a worker returns the result, though such calls ordinarily don't pause anything. There you simply leave the stream open. Both situations appear as a `session.status_idle` event whose `stop_reason.type` is `requires_action`.